**Finaloop in Claude only answers one-off finance questions, right? No dashboards or reports?**

No, the Finaloop plugin's Claude marketplace listing promises more than single answers. It says users can build dashboards and schedule reports in plain English. On the question side, the listing invites users to "Ask anything" and gives five examples: sales and profits, blended ROAS (return on ad spend), true SKU margin (the margin on an individual stock-keeping unit), cash runway and anomalies. So, as the listing presents it, a user could ask Claude about cash runway and also set up a scheduled report by describing it in ordinary language.